"Build responsive web layouts", an article Anthropic published on October 10, 2025, argues that breakpoints should follow the content. A breakpoint is the viewport width at which a CSS media query changes the layout. Picking the right ones, the article says, requires understanding the specific content on the page, not just generic device categories. It illustrates the point with a navigation menu that might need a breakpoint at 920px because its menu items wrap at that width.